**`aud_tenant`: purpose, spelling and format**

`aud_tenant` ("audience tenant") on a `wag` credential selects the account for which a token is issued. The audience is the authorization server receiving the workload authorization grant (beta, Claude Managed Agents), and the tenant is your account there. The field is needed because an organization's issuer is identical across its accounts on that server. Java and PHP name it `audTenant`; C# and Go name it `AudTenant`. Values are printable ASCII without spaces, 256 characters at most.